Chen coaches developers on working with AI tools. To learn whether people keep the changes that Claude Code proposes, he has been sitting beside them and tallying each yes and no on a notepad.

The Claude Code Usage Report already counts these decisions. In this beta Claude API endpoint, `GET /v1/organizations/usage_report/claude_code`, each daily record has a `tool_actions` field, a map keyed by tool type:

```json
"tool_actions": {
  "edit_tool": {"accepted": 25, "rejected": 3},
  "write_tool": {"accepted": 8, "rejected": 0}
}
```

Within each entry, `accepted` is the number of tool action proposals that the user accepted and `rejected` is the number that the user rejected. The values are counts, so Chen computes a rate himself: 25 of 28 `edit_tool` proposals were accepted here. Because the field is a map, his script loops over whichever tool keys appear.